A bootcamp instructor has half an hour free the week before his class's agent competition and wants to get the hosting done. For Agent Battle, the Minecraft workshop on Claude Managed Agents in Anthropic's anthropics/cwc-workshops repository, the runbook `HOST.md` puts pre-event setup at about 30 minutes, done once.

He starts by deploying the event server, which bots connect to and which serves the leaderboard, following `event/README.md`. Fly.io is recommended for its stable URL, restart button and Tokyo region. Cloud Run or any Docker host are alternatives.

The deploy leaves him with an `EVENT_URL`, such as `https://agent-battle-tokyo.fly.dev`, and an `ADMIN_KEY` that he chose during deploy and must keep private. As a sanity check, he opens `EVENT_URL/admin`, signs in with the admin key and confirms that the status cards load.